**Where messages go after you roll back a Claude Code conversation**

Messages that you step back past in a Claude Code conversation are still stored. The session's transcript holds them for as long as that transcript exists, which is until the retention sweep removes it. Prompts you typed are kept in a second place, your prompt history. For this reason, going back through the rewind menu, which the `/rewind` command opens, is not a way to delete messages.